**Claude gift subscription: new and free users**

A Claude gift subscription upgrades a new or free user's account to the gifted plan immediately upon redemption. The user then has full access for the duration of the gift. This outcome is specific to people who are new to Claude or on the free plan; existing Pro and Max subscribers on the web see different results depending on the tier of the gift.